**Can the API reject a lookalike result?**

It can't. Picture a build that's still going while Claude reads an email through another tool, and the email contains text shaped like a build report. Claude sometimes accepts such text as the running call's true outcome. The odds of this kind of prompt injection go up when a result may show up long after its call, and handling it falls to the application. Calls with delayed results like this are async tools, a feature of the Claude Messages API.